# Worked example: building the Sign in with Claude redirect in Python

A web app needs to send a user to Claude after a click on its sign-in button. Sign in with Claude is in beta, and no SDK covers `auth.claude.com`, so the back end builds the URL itself. The Python setup needs `authlib` for the Proof Key for Code Exchange (PKCE) challenge and `httpx` for HTTP requests to `auth.claude.com`.

```python
import secrets
from urllib.parse import urlencode

from authlib.oauth2.rfc7636 import create_s256_code_challenge

AUTH = "https://auth.claude.com"
CLIENT_ID = "clid_01ABcDeFgHiJkLmNoPqRsTuV"
REDIRECT_URI = "https://app.example.com/claude/callback"


def authorization_request() -> dict:
    state = secrets.token_urlsafe(32)
    nonce = secrets.token_urlsafe(32)
    code_verifier = secrets.token_urlsafe(64)
    code_challenge = create_s256_code_challenge(code_verifier)

    query = urlencode(
        {
            "response_type": "code",
            "client_id": CLIENT_ID,
            "redirect_uri": REDIRECT_URI,
            "scope": "openid email",
            "state": state,
            "nonce": nonce,
            "code_challenge": code_challenge,
            "code_challenge_method": "S256",
        }
    )

    return {
        "state": state,
        "nonce": nonce,
        "code_verifier": code_verifier,
        "authorize_url": f"{AUTH}/oauth/authorize?{query}",
    }
```

The first three lines of the function create three new random values, and each has a later job. `state` is compared when the callback arrives. `nonce` is compared when the ID token is validated. The code verifier is sent when the code is exchanged for the ID token.

Eight parameters go into the query string, and `code_verifier` is not among them. Only its S256 hash travels, as `code_challenge`. PKCE with `S256` is required.

On each click, the handler calls `authorization_request()`, stores the result in the user's browser session, and responds with a 302 to `authorize_url`. The browser lands on `https://auth.claude.com/oauth/authorize`, where the user signs in to Claude and approves the app.